The Claude Cookbook recipe "Generate synthetic test data for your prompt template" names two ways to continue after the first test case. One is to generate more test cases. The other is to edit the planning text, the plan that Claude wrote in `<planning>` tags, so that later results change. For its Acme Corporation support bot example, the recipe suggests edits such as using numbered lines, making the documents longer and more detailed, or making the customer support query more or less formal.